**Claude for Work: where Users take usage policy questions**

Claude for Work (Team or Enterprise plan) leaves the customer organization in control of its Users' data. Anthropic only processes that data to provide the service on the customer's behalf, according to the agreement between Anthropic and the customer. Users of such an account should consult their organization's administrators regarding Claude usage policies.